A school district's device manager put the district's organization IDs into the Claude Desktop profile and considered the job done. Later he learns that a teacher chose a personal Claude Console organization at sign-in, and the app works for her without complaint.

This is the expected result when only `forceLoginOrgUUID` is set. That key alone doesn't limit **Sign in with Claude Console**, the browser sign-in that Claude Desktop uses for the Claude API. If a user selects a Claude Console organization that the key leaves out, Claude Desktop 4.16336.0 or later records a warning in `main.log` and still uses the sign-in, so her usage is billed to the organization that she selected.

To have the app refuse such a sign-in, he needs Claude Desktop 5.11492.0 or later and `enforceConsoleSignInOrgList` set to `true` in the same managed profile that holds `forceLoginOrgUUID`.